**Decision guide: questions to settle before adopting Claude Models on Google Cloud (Anthropic managed)**

**Can we reuse our current Anthropic organization?**
No conversion exists, even for an organization that calls the Claude API directly. You create a new organization first and cut over to it.

**Will our setup and stored resources follow us?**
They won't. Workspaces and Claude Console settings need recreating, and IAM roles granted on the Google Cloud project take the place of API keys. Files, skills, batches, and Claude Managed Agents resources are left in the old organization.

**Must everything move at once?**
A gradual move is possible, since the old and new organizations are independent and can handle traffic in parallel. Billing for the old organization stays as it is. Look at the new offering's rate limits before production traffic shifts.

**Who processes the data, and where?**
Anthropic acts as data processor, under the same data retention policy as the Claude API, model-specific requirements included. Certain supporting services, such as Anthropic's trust and safety systems, process data outside Google Cloud.

**If we have workloads that need zero data retention (ZDR), which models can they use?**
A ZDR arrangement might leave some models out. Covered Models, a group that includes Claude Opus 5.6, carry a 30-day retention requirement unless your organization qualifies to use them under ZDR, which your Anthropic account representative can confirm. Without that qualification, keep those workloads on a model free of the requirement, or consider the other ways to use a Covered Model.